Mei, a QA lead, sees that a tool on an MCP server was invoked during a tester's Claude Code session, yet the tester swears no confirmation ever appeared. Their rules say that tool should always ask first.

The call may have come from a mod rather than from Claude. A mod is a plugin that runs code inside Claude Code, and it can call tools on its own through calls such as `$.tool.call` and `$.mcp.call`. Those calls can skip permission rules, permission prompts, a hook's `ask`, and the auto mode classifier. Adding more rules therefore isn't a reliable fix. To limit a user's mod, Mei's administrator can keep it from loading by setting `allowManagedModsOnly` in managed settings, or can handle its calls in a policy mod that the organization installs to watch or refuse what other mods do.